A consultant receives an unfamiliar workbook from a client on short notice and is eager to start typing in figures. A colleague warns that she could break links she hasn't noticed, and she asks what to look at first.

The 3-statement-model skill in Anthropic's anthropics/financial-services repository has Claude review every tab before populating anything, because templates differ in tab naming and organization. Its review checklist has four items:

1. Identify which tabs exist, since not all templates include every schedule.
2. Note any template-specific tabs outside the common names.
3. Understand tab dependencies, for example which schedules feed into the main statements.
4. Locate input cells versus formula cells on each tab.

After this mapping, the skill has Claude show the user the tabs and sections it identified and get confirmation before touching any cells.